**Removing a group, and when the Claude API will not do it**

While a directory is connected, the Claude API cannot delete a group that an identity provider provisioned. Such a group carries the source type `"scim"`. The restriction belongs to the request that removes an RBAC (role-based access control) Group, which places the group's ID in the path:

```http
DELETE /v1/organizations/rbac_groups/{rbac_group_id}
```

The beta API reference names this endpoint Delete RBAC Group.